**Q: Apart from keyword tricks, what below-level supports does k12-lesson-differentiation count as mistakes in math?**

Three more appear in the list of failure modes under rule R4 of the math reference for Anthropic's k12-lesson-differentiation skill. The first is pre-teaching the algorithm before students have conceptual understanding. The second is a pre-filled template in which only the answer is left blank. The third is a multiple-choice item used when the original task requires open production, that is, when students were meant to produce the response themselves. These sit alongside keyword strategies as things Claude is instructed to avoid on below-level materials, under the rule's principle that scaffolds should support thinking without revealing answers.